**Managing registrants for a Zoom recording**

Updating the status of someone registered for a Zoom recording calls for `PUT /meetings/{meetingId}/recordings/registrants/status`. The registration questions are read with GET and updated with PATCH on `/meetings/{meetingId}/recordings/registrants/questions`. Creating a recording registrant is a POST, and listing registrants is a GET, both on `/meetings/{meetingId}/recordings/registrants`. Together these five operations sit under the Cloud Recording tag of the Zoom Meetings API in the inventory of the partner-built Zoom plugin, held in Anthropic's anthropics/knowledge-work-plugins repository.